Successful session creation in Claude Managed Agents does not prove that an agent can reach its external services. An MCP server host blocked by `limited` networking is caught early, as a 400 from `sessions.create()`. Two failures slip past that call and appear only on first use: an incorrect credential, and a blocked host that the agent contacts from the sandbox at run time. Asking the agent to confirm access and list 1-2 items without beginning the task exposes both before the real kickoff. This single probe turn is the smoke test, and a job with no external dependencies can omit it.